**I updated the underlying agent and it went through fine, so my Claude Managed Agents session with the long-running workflow has the change now, yes?**

No. Updating the underlying agent is accepted while a workflow run is open, but the session keeps its own copy, so the edit doesn't change it.

Changing the session's copy means updating the session's `agent` field, and that returns 400 with `error.details.error_code: "workflow_run_open"` while any run is open, paused runs included. If the same request carries other fields, such as `budget`, the whole request is rejected and none of it applies.

Either ask the agent in a `user.message` to stop its runs, or wait until every run has its `workflow_run.status_ended`, and then update the session. A workflow run is one execution of the agent's multi-agent program. Claude Managed Agents is in beta.